Claude Haiku 5.5 and Claude Sonnet 5.6 are the two lowest-priced models in the current Claude lineup.

| Model | Input / output per million tokens | Thinking | Knowledge cutoff |
| :-- | :-- | :-- | :-- |
| Claude Haiku 5.5 | From $0.10 / $0.50 | Adaptive | June 2026 |
| Claude Sonnet 5.6 | $2 / $10 | Adaptive (always on) | October 2026 |

Both default to `medium` effort on the Claude API. Their 1M-token context window and 128K-token max output equal those of Claude Opus 4.7.